**Task budgets: start at p99, then tune**

A task budget is the advisory token total that a Claude Messages API request sets for an agentic loop (beta, header `task-budgets-2026-03-13`). The recommended opening value is p99, the 99th percentile of per-task token spend measured on real tasks. That value is provisional. Run the agent on a supported model such as Claude Opus 5.6, check how its behavior changes under the budget, and move the number up or down. A single fixed default is the wrong basis; the actual distribution of task lengths should decide.